Self video and remote video get separate handlers in the GTK quickstart that the Zoom plugin's SDK Wrappers and GUI Integration guide outlines for Linux: `PreviewVideoHandler` for the former and `RemoteVideoRawDataHandler` for the latter. Rendering with SDL2 lives in `VideoRenderer`, and `VideoDisplayBridge` connects the Zoom SDK to that renderer. The program's main entry shares `zoom_v-sdk_linux_bot.cpp` with the GTK user interface. Compiling produces the `SkeletonDemo` binary, and the project is named `videosdk-linux-gtk-quickstart`.